While connecting a recipe app's chat backend to the Claude API, a developer typed the identity provider's address into the Claude Console by hand and dropped the final slash. The backend now gets a `401`, and the **Authentication events** tab reports `jwt_issuer_mismatch`.

The backend uses Workload Identity Federation to exchange a JWT-SVID, the short-lived identity token issued by Idira Secure Workload Access (SWA), for an Anthropic access token. The token names its issuer in the `iss` claim, and that should be the URL registered on the federation issuer.

First confirm that `iss` really is the issuer URL of the SWA trust domain. If it is, set the federation issuer's `issuer_url` to exactly that value. When `iss` ends with a trailing slash, `issuer_url` needs the slash too.